**Verifier, challenge and state in a Zoom App backend**

PKCE ties an authorization to two linked values: a random code verifier and a code challenge derived from it by hashing. The In-Client OAuth example in the partner-built Zoom plugin, part of Anthropic's knowledge-work-plugins repository, generates both in an Express backend, together with a third random value called the state.

```javascript
const verifier = crypto.randomBytes(32).toString('hex');
const challenge = crypto.createHash('sha256')
  .update(verifier)
  .digest('base64url');
const state = crypto.randomBytes(16).toString('hex');
```

The verifier comes from 32 random bytes written as hex, the challenge is its SHA-256 hash in base64url form, and the state comes from 16 random bytes written as hex. The three values travel differently. The verifier never goes to the frontend: it stays server-side, stored in the session next to the state. The `/api/auth/challenge` endpoint hands the frontend only `codeChallenge` and `state`.

Each value has its later use. The state provides CSRF protection. When `/api/auth/token` receives a request, it compares the incoming `state` with the session's copy before any exchange, and a mismatch ends the request with HTTP 403 and the error 'Invalid state'.

The verifier is used in the exchange itself. The backend POSTs to `https://zoom.us/oauth/token` with four params: `grant_type: 'authorization_code'`, the `code`, a `redirect_uri` read from `ZOOM_APP_REDIRECT_URI`, and `code_verifier` taken from the session. The app identifies itself with a Basic Authorization header holding `ZOOM_APP_CLIENT_ID:ZOOM_APP_CLIENT_SECRET` encoded in base64.